**The managed-settings `env` block for SIEM export in Claude Code**

The `env` block in Claude Code managed settings can configure OpenTelemetry export to a SIEM. This one exports events only, with full tool detail for MCP and Bash auditing:

```json
{
  "env": {
    "CLAUDE_CODE_ENABLE_TELEMETRY": "1",
    "OTEL_LOGS_EXPORTER": "otlp",
    "OTEL_LOG_TOOL_DETAILS": "1",
    "OTEL_EXPORTER_OTLP_LOGS_PROTOCOL": "http/protobuf",
    "OTEL_EXPORTER_OTLP_LOGS_ENDPOINT": "https://siem.example.com:4318/v1/logs",
    "OTEL_EXPORTER_OTLP_HEADERS": "Authorization=Bearer your-siem-token"
  }
}
```

Tool detail can carry the same sensitive content as the session, so the receiving collector must be approved to hold it. Sessions that export to the Enterprise Admin Console's collector skip this block and have events forwarded from that collector.